AI agents can do much of the searching needed for a cryptographic inventory, according to Anthropic Cybersecurity Lead Michael Moore. A cryptographic inventory records where an organization uses cryptography, and it is the starting point for a post-quantum cryptography migration. Moore wrote in "Seven security projects for defenders to start now" (December 18, 2026) that agents can scan code and configurations for cryptographic libraries, algorithms, and certificates, and can keep the inventory current as systems change.